**Month-end close checklist: reconciling Claude Platform on AWS charges**

Finance teams that close the books on Claude Platform on AWS work with a unit called the Claude Consumption Unit (CCU). It exists solely for Marketplace Platform invoicing, and it replaces per-million-token amounts on the invoice. The checks below follow the path of a charge through AWS Marketplace.

1. **Find the line.** Expect one CCU line item on the AWS bill for Claude Platform on AWS.
2. **Translate it into dollars.** One CCU is fixed at $0.01 USD, so 100 CCUs stand for $1.00 USD of fees owed. A line of 48,000 CCUs represents $480.00. Those fees are calculated at the prices in the API section of the Claude pricing page (claude.com/pricing#api), with any discounts already applied.
3. **Match the timing.** Anthropic sends CCU quantities to AWS Marketplace every hour, while the invoice arrives monthly.
4. **Skip the prepaid balance.** No prepaid credits exist on this platform. Payment is in arrears only, which means that usage is paid for after it occurs.
5. **Separate the tax.** The metered CCU quantity is a pre-tax figure. AWS Marketplace handles tax.
6. **Pick the right tool for detail.** AWS Cost Explorer presents the spend as aggregated CCUs. When a reviewer asks what makes up the total, open the Claude Console, which is accessed through the AWS Console and offers a real-time breakdown.